**Claude Code `defaultMode` in VS Code and cloud sessions**

*My project's default permission mode works in the terminal, but the VS Code extension seems to ignore it, and a cloud session ignored `dontAsk`. Are they reading something different?*

They are. When the VS Code extension starts a conversation, Claude Code takes `permissions.defaultMode` from just three places: user settings (`~/.claude/settings.json`), managed settings, and values passed with `--settings`. A value in `.claude/settings.json` or `.claude/settings.local.json` isn't read for those conversations, so move it to your user file.

Cloud sessions restrict the values instead. From this key, Claude Code honors four modes there: `acceptEdits`, `plan`, `default`, and `auto`. Since `dontAsk` and `bypassPermissions` aren't among them, setting either has no effect in a cloud session.